A teammate posts a question at the top level of a Slack channel, tags nobody, and gets an answer from Claude. The next untagged question gets none. Both outcomes are normal for Claude Tag, Claude's presence in Slack for Team and Enterprise plans: at the top level of a channel, or of a group direct message that includes Claude, an unprompted reply depends on its judgment that it can answer or take on the task. No mention is needed in one-to-one direct messages where those are enabled, or in threads it is already part of, unless someone has quieted the thread.